Plain YAML files and `kubectl apply` are all that a brewery's operations engineer uses, and he has no plan to install charts with Helm. He wants claude.ai to read fermentation data from an MCP server, and he hopes the deployment will generate its own certificates.

For an MCP tunnel in Claude Enterprise, his deployment method settles the choice. Both `kubectl apply` and Kustomize need the **Your own server certificate** option. He creates a dedicated certificate authority (CA), and he issues and renews the server certificate for the stack's proxy, `mcp-proxy`, himself. The CA key stays out of the deployment.

A second rule applies if the brewery adds clusters. When several clusters share one CA, they need either **Your own server certificate** or **Your own CA**; the setup token option, where the stack creates the CA, doesn't fit.